**Root or non-root: choosing the caller for `srt` on Linux**

Anthropic Sandbox Runtime (`srt`) can be started by root or by an ordinary user. Its README prefers the ordinary user wherever the choice exists.

**If you can run as non-root, do so.** The sandboxed command then holds no capabilities at all, and the capability requirement below does not apply.

**If the caller must have euid 0, check `CAP_SETFCAP`.** It has to be in the capability bounding set. Bubblewrap's user namespace maps the caller's uid, and Linux 5.12, like older distribution kernels that backported the change, maps uid 0 only for a creator that held this capability. Docker's default set includes it. `capsh --drop=cap_setfcap` and a tightened `CapabilityBoundingSet=` take it away.

**Know what protects files under root.** With the seccomp isolation layer, root's command has a full capability set inside the helper's nested user namespace, so the filesystem policy rests on the helper's namespaces filter. That filter returns `EPERM` for `setns`, `mount`, `umount2`, `pivot_root`, the newer mount calls, and `unshare` or `clone` with the user- or mount-namespace flag. For `clone3` it returns `ENOSYS`, steering libc and language runtimes to `clone`. In the helper's own user namespace, `user.max_user_namespaces` is zero.

**Tell a refusal from a warning.** A missing `CAP_SETFCAP` is fatal: each sandboxed command fails with `Operation not permitted` while writing a uid map, and `initialize()` refuses to start once bubblewrap has confirmed it. An old bubblewrap is handled more lightly. `checkDependencies()` runs `bwrap --version` once for each `bwrap` path, remembers the result for the process's lifetime, and only warns, naming the version, when it is older than 0.5.0.